An agent that both operates a computer and consults an advisor model has two settings to update. Its computer use tool should become `computer_toolset_20260801`, since `computer_20251124` now draws a 400 on all platforms but Amazon Bedrock. Its advisor tool should name either `claude-mythos-5-2` or `claude-fable-5-2`, the only advisors allowed. Both requirements come into force once the executor is Claude Fable 5.2.